On a password-audit dashboard, every seat on a customer's team sees the same banner, and the designer wants to put the Anthropic Verification Portal link in it so that somebody will click.

Two properties of a Claude Platform enrollment link argue against that. First, anyone who has the link can use it until it expires, about an hour after creation, so it should go only to the end customer it was created for. Second, only an admin or owner of an Anthropic organization can link a user profile, the record that identifies that customer's traffic on the platform. An analyst without that role can't complete the step. The dashboard should deliver the link to an admin or owner of the end customer's Anthropic organization, and keep it out of broad banners or other places where unintended people could copy it.